The `daily-production-report` skill in the Claude for Manufacturing plugin prints four lists beneath its floor schematic, the map that places each machine's numbers where the machine stands. They are: not on the floor plan; on the plan with no data; OEE not computable, with the reason given; and mapping not confirmed. OEE is overall equipment effectiveness, the figure that colours the map. Each of the four lists is printed with its count.